**Q: How can I tell a first-time GitHub integration setup from someone turning it back on? I'm seeing `previous_enabled: null` on some events and don't know what that means.**

In the Compliance API activity `claude_github_integration_created`, which `GET /v1/compliance/activities` returns when a GitHub integration is enabled for the organization, `previous_enabled` says whether the integration was enabled before the change. It is null when the integration had never been configured, which matches a first-time setup. The companion field `enabled` says whether the integration is enabled after the change. This activity can also include `attestations`, an array of objects. The `claude_github_integration_deleted` activity, recorded when an integration is disabled, has `enabled` and `previous_enabled` too. All of these fields are optional.